**Billed by AWS, governed by Anthropic's terms**

An AWS bill for Claude Desktop inference does not always mean that AWS terms govern the conversations. In one configuration of Claude Desktop on 3P (third-party mode, with a provider chosen by the customer), usage charges come from AWS while conversations go to Anthropic under Anthropic's Commercial Terms of Service. The provider that works this way is Claude Platform on AWS.